**Attribution: giving credit to individual changes in Claude API latency work**

A final configuration for a Claude API workload usually contains several kept changes, and a report has to say what each one contributes. How that contribution is expressed depends on how the configuration was found.

*Measured alone, then combined.* In the ordinary procedure, each candidate is timed by itself against the current setup. The candidates that helped are then run together, because latency effects do not simply add and the combined result needs its own measurement. Under this procedure a kept change is credited with its own measured ratio, and the figure is labeled as measured alone so that nobody reads it as a share of the combined gain.

*Found by search.* When many levers compete, or when model and effort (the setting that is lowered to reduce thinking) are in play, a search over configurations is the approach to consider. After a search, a kept change's contribution is stated by removal: how the result moves when that single change is taken out.

These contributions sit beneath the headline results. Where a lever that costs money was measured, there are two such results, the best at no extra cost and the best within the cost limit. Each is described by seconds, quality, cost per task and the count of runs supporting it, with the per-change contributions listed underneath. Sometimes one configuration fills both roles, and the report states that. If a latency target was given, each result is checked against it. No billed run is made merely to complete the report.